**What is the Folder plugin for Claude?**

Folder is a plugin listed in the Claude Marketplace on claude.com. Its listing describes the purpose in one line: "Find, read, save and edit files in your Folder folders." The plugin therefore deals with the files that a person keeps in Folder, and the four actions it names are locating a file, reading it, saving it and editing it. The listing page offers an "Add to Claude" link. Beyond the one-line summary, the plugin's included skills also cover sharing by link, selling or giving away files, publishing artifacts and putting a folder online as a website.